**What the GitHub integration reads**

Claude's GitHub integration gives Claude the file names and file contents of the repository content you add to a chat or project. Its reach stops there. Commit history, pull requests, issues, and repository metadata aren't retrieved, so Claude doesn't see them. A question about how the code in a file works is within scope, while a question about what was discussed on a pull request isn't.